**Q: We've had a Legacy ZDR arrangement for a long time. Doesn't it already give every customer of ours zero data retention on Covered Models?**

A: Not by itself. For a Claude Platform vendor whose end customers apply to Anthropic directly for zero data retention (ZDR), three pieces work together, and each does a different job. Your Legacy ZDR arrangement provides ZDR. The Platform Zero Data Retention terms, which your admin accepts in the Verification Portal, extend that ZDR to the Covered Models the terms cover. Anthropic's approval of individual end customers then sets which of them can use ZDR on those models. A customer that Anthropic hasn't approved stays in your workspace with 30-day retention for the models that the terms cover.